The New Relic connector for Claude is read-only, as a note in its Claude marketplace listing states. Claude can query, find, review and analyze New Relic data through it, but the connector does not write changes back. Its visibility is also bounded by the person who connects it: Claude sees only the accounts and data that this person's New Relic user can access.